**What's the minimum I have to set on `anthropic_beta_external_storage`, and can I point it at a different bucket later?**

Only `provider_config` is required. It holds two optional nested attributes, `aws` and `gcp`, which describe where the bucket lives. A minimal block in the Anthropic Terraform provider looks like this:

```terraform
resource "anthropic_beta_external_storage" "example_beta_external_storage" {
  provider_config = {
    aws = {
      account_id  = "111122223333"
      bucket_name = "acme-safety-retention"
      region      = "us-east-1"
    }
  }
}
```

Pointing it elsewhere is not an in-place edit. Any change to `provider_config` replaces the resource, meaning Terraform destroys it and creates it again. Because the API refuses to delete storage that is in use, that replacement fails while the storage is in use.